A Claude Code setup can be built over time instead of all at once, since every extension has a recognizable trigger that signals when to add it. Teams tend to end with packaging as a plugin, preceded by hooks, subagents, a code intelligence plugin, MCP servers, skills, and an output style, in approximately that reverse order. The starting point for a new user comes before all of these: write the project's conventions into CLAUDE.md, which Claude sees every session.